Looking through his chat history in CAIS, an advisor finds a three-word message sent in one of his threads: "The Vasquez Household." He wonders whether Claude was guessing which client he meant.

That message follows a rule in `providers/cais/ask-caisey.md`, part of Anthropic's Claude for Financial Advisors plugin. CAISey, CAIS's assistant, sometimes lists households with matching names and asks which is meant. If exactly one listed household is the one Claude was handed, Claude is told to reply once, in the same thread, with the name as CAISey listed it and nothing more. CAISey then answers the question first asked. The file says this is not resolving identity: the household is the one Claude was handed, and the reply only tells CAISey which of its records carries that name. The reply applies only when exactly one listed household matches.